Content Pieces Needed is the sixth of ten sections in the brief generated by the campaign-plan skill in Anthropic's Marketing plugin. It lists every content asset required for the campaign. Each entry gives the asset's name and type (blog post, email, social post, ad creative, landing page, and so on), a brief description of what it should contain, a priority of must-have or nice-to-have, and a suggested timeline for creation.